A team might call Claude directly through the Claude API or through a cloud provider. On AWS, the options include Claude Platform on AWS and Amazon Bedrock, with bedrock-runtime among them. Claude Models on Google Cloud comes in an Anthropic managed and a Google managed form, and Microsoft Foundry is another route. On each of these, one feature decides whether a supported model can use the thinking blocks that code returns from previous turns, and it is marked stable. That feature is preserved thinking.